**Q: Why doesn't this pay period show up when I list payrolls in Gusto?**

The likely cause is the default date range. According to the connector notes in Anthropic's small-business plugin, a bare call to `list_payrolls` covers pay periods ending in the past six months up to today, so a current period that has not ended yet is missing. To find the run to stage, the notes say to pass this filter:

```
processing_statuses: unprocessed
```

Combine it with an `end_date` up to three months ahead, then pick the item whose `check_date` is nearest. An item with `calculated_at: null` is a payroll whose roster is not yet materialized.